A controller at a software company keeps her books in an ERP system and is tired of exporting reports into spreadsheets before she can ask an AI assistant anything about them. She wants Claude to reach the accounting records directly. If her company uses Rillet, there is a plugin for this in the Claude marketplace, listed at claude.com/marketplace/plugins/rillet. Its tagline reads "Search, analyze, and act on your Rillet ERP data." The plugin works by connecting Claude to the Rillet general ledger, the central record of a company's accounting entries. To start, she opens the listing page and uses its "Add to Claude" button. The tagline names three kinds of work: finding data, analyzing it, and taking action on it.